Among the jobs of the thread helper in Anthropic's SDK is refusal handling. The helper works with message threads, a beta of the Claude Messages API (header `message-threads-2026-08-12`) in which the server keeps a conversation and later requests send only new messages. When a response has `stop_reason: "refusal"`, the helper does not continue from it. It starts a new thread on its own, following the rule that a refused thread is replaced by one that leaves out or rephrases the turn behind the refusal.